**New to the Claude API. Where do I see how many tokens a call used, and how many came from the cache?**

Look at the reply's `usage` object. It has four counts: `input_tokens`, `cache_creation_input_tokens` (tokens written to the prompt cache), `cache_read_input_tokens` (tokens read from it) and `output_tokens`. With the Python SDK, Anthropic's latency optimization cookbook collects them like this:

```python
usage = message.usage
counts = {
    "input_tokens": usage.input_tokens,
    "cache_write": usage.cache_creation_input_tokens or 0,
    "cache_read": usage.cache_read_input_tokens or 0,
    "output_tokens": usage.output_tokens,
}
```

The `or 0` on the two cache fields turns an empty value into zero, so you can add or multiply the counts safely. The keys `cache_write` and `cache_read` are the cookbook's own short labels, while the longer names on the right are the fields that the API reports.